Grace, a DevOps engineer at a ticketing company, locked Claude Code logins to the company's claude.ai organization. While reviewing an automation setup, she finds a token that a teammate generated from a managed laptop under a different organization.

Claude Code's login paths differ in how they treat `forceLoginOrgUUID`, the managed setting that lists allowed organizations. Terminal logins, VS Code extension logins, and Agent SDK logins verify it for claude.ai account logins. Two commands don't: `claude setup-token` and `/install-github-app` enforce only `forceLoginMethod`, the setting that names the login method. Either command can therefore mint a token in a different organization, even on a machine where `forceLoginOrgUUID` is deployed.

Grace's configuration is working as designed, so she can't count on the organization list to cover tokens created by those two commands.